**Q: A teammate told me that section headings and divider lines from Markdown don't work in Slack messages. True?**

Your teammate is correct. According to the slack-messaging skill in the partner-built Slack plugin (anthropics/knowledge-work-plugins repository), Slack does not support Markdown headers such as `## headers`, and it does not render `---` as a horizontal rule. The skill lists both among the common mistakes to avoid when writing mrkdwn, Slack's own markup syntax. For a heading, it offers a substitute: put bold text, written with single asterisks, on its own line.

```
*bold text*
```

For the horizontal rule, the instruction is simply not to use `---`.